Rejected memory writes in a Claude Managed Agents session whose memory store (public beta) is still attached can point to a permanent change in that store's state. The same state prevents new sessions from attaching the store, blocks updates to the store itself, and stops anyone from creating or updating the text files, called memories, inside it. Existing attachments continue regardless. This is the result of `archive`, which cannot be undone.